**Do we have to receive whole files just to check their labels?**

*Our policy only looks at Microsoft Purview labels. If we enable upload checks for claude.ai, I figured our server has to take in every file in full. True?*

No. With file checks, a beta Inference hooks feature for Claude Enterprise, the request sent to your AI security server (the file frame) carries the file's content only when the **Send file content** setting is on. Leave it off and the frame still holds the file's metadata and sensitivity labels. That lets a security team check Microsoft Purview sensitivity labels, also called MIP labels, and allow or deny the upload without inspecting the full file. Turn **Send file content** on if your verdict depends on what the file contains.